Modifying or adding to an existing work can count the same as other original authorship when it is intentionally submitted to Anthropic, PBC. The submission must be for inclusion in, or documentation of, a product that Anthropic owns or manages, which the legal text calls the "Work". An original work of authorship submitted on those terms is a "Contribution" under the Anthropic Terraform project's Individual Contributor License Agreement (CLA) v2.2.